**Parsing the dates on an organization invite**

Code that tracks when an organization invite was created or when it expires should parse RFC 3339 datetime strings, the format in which the Claude API gives these times. A value like `2024-10-30T23:58:27.427722Z` marks creation and arrives in `invited_at`, while a value like `2024-11-20T23:58:27.427722Z` marks expiry and arrives in `expires_at`. Both fields belong to the response of Create Invite (POST `/v1/organizations/invites`). The acceptance time, `accepted_at`, is either a string in that format or null.